`client_secret_basic` and `client_secret_post` are the two `token_endpoint_auth` types for confidential OAuth clients in a Claude Managed Agents (beta) vault credential of type `mcp_oauth`. Both go in the credential's `refresh` block, which enables automatic token renewal, and both include a `client_secret`. What separates them is the route that secret takes to the token endpoint. With `client_secret_basic` it is sent via HTTP Basic auth, while `client_secret_post` places it in the request body.

```json
"token_endpoint_auth": { "type": "client_secret_basic", "client_secret": "..." }
```